**The intake form contract and timeouts**

The intake form contract in Anthropic's claude-for-manufacturing plugin states: "Nothing in this contract lets a timeout become a decline." Two rules back this up. The `inquiry_state` field, whose values are `open`, `stale` and `superseded`, has no `closed` or `declined` value. In addition, the `customer-inquiry-intake` skill never writes `bid_decision_state: declined`. That value is written only by an estimator.